**Q: My Claude API agent uses both a message thread and the advisor tool. How far does my `thinking` setting reach, and can I adjust it as the conversation goes on?**

Each feature draws its own boundary. With the `thread` field, `thinking` is fixed for the life of the message thread, so choose the type before you start. Two subfields stay adjustable: `display`, which selects the text that thinking blocks hold, and `block_binding`, which belongs to preserved thinking and needs the `thinking-binding-controls-2026-08-01` beta. You could therefore move from `"omitted"` to `"summarized"` partway through, but you couldn't move from `"adaptive"` to `"disabled"`.

With the advisor tool listed in `tools`, the request's `thinking` value applies to the executor only. It doesn't configure the advisor.